In screen reader mode, Claude Code pauses for 3 seconds between the confirmation line it prints at startup and the first prompt, giving the screen reader time to finish that line. Pressing any key ends the pause. A user who wants a different wait, and who runs Claude Code v2.1.217 or later, can change its length with the `CLAUDE_AX_STARTUP_QUIET_MS` environment variable.